A shared spreadsheet is how a furniture-restoration workshop's two developers remember their bulk jobs: whoever sends Claude a set of condition write-ups pastes the job's ID into a new row. Rows get skipped, and the sheet no longer says which jobs exist.

Those jobs are Message Batches, and the Claude Ruby SDK can go through the existing ones. Call `list` on `client.messages.batches` and chain `auto_paging_each` onto it.

```ruby
client.messages.batches.list.auto_paging_each do |batch|
  puts "#{batch.id} #{batch.processing_status}"
end
```

The output pairs each ID with its state. To pick out finished batches, compare `processing_status` with the Symbol `:ended`, because the String `"ended"` never matches. An ID found this way can be passed to `client.messages.batches.results_streaming` to read the output, or to `client.messages.batches.cancel` to stop the batch.